**We run Claude Opus 5.5 in production with no errors, but I suspect outdated reasoning is slipping through. Can I detect that without altering behavior?**

Yes. On Claude Opus 5.5, as on Claude Fable 5.1, Claude Sonnet 5.5, and Claude Haiku 5.5, a request can fail the prefix check (thinking blocks whose preceding `system`, `tools`, or messages changed) and get no error, in which case the failing blocks reach the model. To spot them, send the Claude API the beta header `thinking-binding-controls-2026-08-01`, leave `prefix_mismatch_behavior` unset, and log the `input_transformations` array from each response. The header adds that array and leaves the model's input untouched. Look for entries of type `thinking_mismatch_allowed`.